To retrieve one trial's eligibility, outcomes, design and contacts, Claude passes the trial's identifier to `get_trial_details`:

```
nct_id (e.g., "NCT04267848")
```

Candidate trials are found with `search_clinical_trials`, which accepts `condition`, `intervention`, `sponsor` and `location`, a `status` of "recruiting", "active", "completed" or "all", a `phase` from "1" to "4", and `max_results` (25 by default, 100 at most). Both tools belong to the ClinicalTrials.gov MCP Server, and the clinical-trial-protocol skill in Anthropic's anthropics/healthcare GitHub repository relies on them in Step 3 of its research step.